**Decision guide: what the policy-starter skill settles before it drafts**

Four questions determine how a run of the policy-starter skill proceeds. The skill drafts AI usage policies for attorney review and is part of the ai-governance-legal plugin in Anthropic's claude-for-legal repository.

**Is the practice profile populated?** The profile is the team's configuration file at `~/.claude/plugins/config/claude-for-legal/ai-governance-legal/CLAUDE.md`, and Claude is told to read it before drafting every time.
- If it is unpopulated, Claude is to stop and direct the user to `/ai-governance-legal:cold-start-interview`.
- If it is populated, the run continues.

**Are matter workspaces enabled?** These workspaces give each matter its own folder.
- If they are disabled, which is the default for in-house users, practice-level context applies.
- If they are enabled and no matter is active, Claude is to ask the user to run `/ai-governance-legal:matter-workspace switch <slug>` or say `practice-level`.
- Outputs for a matter are written to its folder. Files from a different matter are never to be read unless `Cross-matter context` is `on`.

**Does `## AI policy commitments` have content?**
- A populated heading makes the job an update, in which the existing policy is the base and Claude proposes changes to it.
- An empty heading makes the job a first-cut draft.

**What should the policy cover?** This question belongs to the user. The skill requires a scope interview on the sections needed, the audience and the deployment context, and it tells Claude not to skip ahead to drafting. The user picks the sections, on the skill's reasoning that a policy attempting to cover everything ends up covering nothing.